**We tune the thinking budget per request and our cache hits dropped, though the prompt text is untouched. Are those connected?**

They can be. With prompt caching on the Claude API, the thinking configuration is rendered into the prompt, so altering it affects the cache even when your own text stays the same.

Changing thinking parameters, whether by switching modes or by changing the budget in extended mode, invalidates cached message prefixes. It can invalidate cached system prompts and tools too. Changing the effort setting, `output_config.effort`, can do the same.

To avoid this source of invalidation, keep the thinking mode, the extended-mode budget and the `output_config.effort` value constant across the requests that should share a cached prefix.